**The Client authentication tab and operator-only authentication**

The **Client authentication** tab of an app in the Claude Console holds the switch **Disable operator-only tokenless authentication**, listed under the operator service account. Turning it on opens a dialog box where you confirm, and afterward only a customer's own access token can bill that Linked billing customer. The Console looks at three things only: `billing:attribution`, `offline_access`, and a default workspace. Verifying that you store a refresh token for each linked customer, and that their access tokens work in requests, is left to you beforehand. This feature is in beta with Claude Platform OAuth.